**One changed line in a config file, as the API reports it**

When Claude flips a setting in `config.json` inside its sandbox, the response gives old and new line positions plus a diff:

```json
{
  "type": "text_editor_code_execution_str_replace_result",
  "old_start": 3,
  "old_lines": 1,
  "new_start": 3,
  "new_lines": 1,
  "lines": ["-  \"debug\": true", "+  \"debug\": false"]
}
```

Viewing that file would instead yield `file_type`, `content`, `num_lines`, `start_line` and `total_lines` under `text_editor_code_execution_view_result`. Creating it would yield `is_file_update`, showing whether it existed beforehand, under `text_editor_code_execution_create_result`. All three come from `text_editor_code_execution`, a sub-tool of the Claude API code execution tool.